Newly in charge of paying bills at a family-run bike shop, Tomás wants a list of the ways a supplier bill can go wrong. The ap-processor skill in Anthropic's small-business plugin names six exception types for vendor bills:

1. **Price above PO:** the billed price is higher than the purchase order (PO) says.
2. **Billed more than received:** the bill counts more units than the receiving ticket shows.
3. **Received but never billed:** a receiving ticket has no matching bill.
4. **Billed, never received:** a bill has no receiving record.
5. **Duplicate:** the same invoice number appears twice.
6. **Unreadable field:** part of the bill, such as the total, cannot be read.

Whichever type Tomás runs into, the skill has Claude word it specifically, with the vendor, invoice number, both numbers and dollar impact, because vague exceptions get ignored.